`read:compliance_user_data` and `delete:compliance_user_data` are the Compliance API scopes that cover claude.ai chats, files, and projects. A Compliance Access Key with `read:compliance_user_data` retrieves that content, and one with `delete:compliance_user_data` deletes it. Compliance Access Keys have the prefix `sk-ant-api01-` and are created in claude.ai. A Console Admin API key can't carry the scopes for the chat, file, and project endpoints.